**Rerunning evals at three levels after a model change**

The amount of thinking at a given effort level can differ from one Claude model to another, even though the levels rank the same way across models. A migration to Claude Fable 5.2 therefore opens with fresh measurements on your own evals at three levels: `high` first, set explicitly, followed by `medium` and `xhigh`. The Claude API setting being varied in these runs is `effort`.